**Claude Opus 4.5 wrapped a private function in null checks and built a utility class I call exactly once. Where should the line be?**

Anthropic's sample anti-overengineering prompt, meant for this tendency in Claude Opus 4.5 and Claude Opus 4.6, draws it this way:

```text
- Defensive coding: Don't add error handling, fallbacks, or validation for scenarios
that can't happen. Trust internal code and framework guarantees. Only validate at system
boundaries (user input, external APIs).

- Abstractions: Don't create helpers, utilities, or abstractions for one-time
operations. Don't design for hypothetical future requirements. The right amount of
complexity is the minimum needed for the current task.
```

Under these rules, validation stays where user input or external API data enters the system. Checks for impossible cases inside trusted code go, and so does a utility class that serves a single operation.